Content can still be assessed when a team has no brand guidelines. A reviewer can see whether the first paragraph makes the main message clear, whether sentences are concise and logically ordered, and whether references are unambiguous. The reviewer can also look for steady tone and formatting, one term per concept, freedom from typos, grammar errors and awkward phrasing, an audience-appropriate tone, and substantiated claims. Those tests, grouped as clarity, consistency and professionalism, form the generic review of the `brand-review` skill in Anthropic's Marketing plugin.